**Our booking software isn't among the connectors business-pulse names. Does that mean it can never show up in the snapshot?**

It doesn't. The business-pulse skill in Anthropic's small-business plugin calls its named connectors "the tested paths, not a wall." When an owner wants the pulse to use a tool that isn't connected or isn't listed, the skill tells Claude to offer `build-connector`, another skill in the plugin that sets up such connections.

Once the connection exists, the tool joins business-pulse like any other optional connector. It also falls under the same approval gates, meaning the points where the owner must confirm before an action is taken, so a newly added tool gets no looser treatment than the listed ones.